Every time Ahmed starts a new Claude Code session on his TypeScript project, he finds himself repeating the same correction: this codebase uses named exports, not default ones. CLAUDE.md solves the repetition. It is the file where the conventions Claude learned get recorded, so that every Claude Code session starts with that context instead of Claude relearning it.

Ahmed can turn the correction into a rule at the moment he makes it:

```text
you keep using default exports when this project uses named exports. add a rule to CLAUDE.md so this stops happening
```

The export style is only an example, and he can substitute any convention his project follows. With the rule written into CLAUDE.md, the next session begins with it already in its context.